One company might run a Java backend, a TypeScript web service and a few Rust tools, and want all of them to call Claude models on Claude Platform. Each of those languages has an official library from Anthropic, as do Python, C#, Go, PHP and Ruby, though the Rust one is marked beta. These libraries are the Anthropic client SDKs, and their built-in features are retries, error handling and streaming.